**Questions and answers: how things stop in Claude Code**

*How do I cancel a goal?*
A goal is a completion condition set with the `/goal` command, for instance `/goal all tests in src/billing pass, and the type checker reports zero errors`. Claude works across turns until an evaluator confirms it. To cancel it, run `/goal clear`.

*How do I stop a self-paced loop?*
Loop is the Claude Code feature that runs a prompt on an interval between turns, and the interval can be self-paced or fixed. For the self-paced kind, press Escape during the wait before its next run.

*And a loop on a fixed interval?*
Ask Claude to cancel it. Without that request, a fixed-interval loop goes on running until seven days pass.

*What happens to a worktree when its session ends?*
A worktree is the independent file tree that a parallel session receives when started with a command such as `claude --worktree feature-auth`. On exit, the worktree is removed automatically if it is clean.

*Is there a case where Claude checks before removing it?*
Yes. When you have named the session, Claude asks you first.

| To end this | Do this |
|---|---|
| Goal | Run `/goal clear` |
| Self-paced loop | Press Escape while it waits |
| Fixed-interval loop | Ask Claude to cancel, or it ends after seven days |